A silent Zoom WebSocket connection, one on which no events arrive, has two common explanations. Either the developer is testing something that the subscribed event topics don't match, or the app or subscription hasn't been enabled or deployed in the way the account settings require. Both causes are listed under "No Events Received" in the "Common Issues" WebSockets troubleshooting guide, which is part of the Zoom plugin for Claude, a partner-built plugin in Anthropic's knowledge-work-plugins repository.